**All I need is a Claude Managed Agent that reads a GitHub repo and explains the code to me. Can I skip the token, or at least avoid giving it write access?**

You can't skip it, but you can keep it read-only. On a Managed Agents `github_repository` resource, `authorization_token` is a required field, and its value is a GitHub Personal Access Token with access to the repository.

Fine-grained PATs have two relevant permission levels:

- `Contents: Read` allows cloning only.
- `Contents: Read and write` allows pushing changes and creating pull requests.

An agent that only explains code gets by with `Contents: Read`. If you later want it to push a fix or open a pull request, switch to a token with `Contents: Read and write`. Pull requests additionally require GitHub MCP server access.